Priya builds a sales dashboard that her company's account managers use inside Claude. It has charts and a long table, and in the chat it feels cramped. People ask Claude a follow-up question and want to keep looking at the numbers while they read the answer.

Her dashboard is an MCP App, and when the conversation is too small for an MCP App, Claude can show the app in a larger area. On the web and in Claude Desktop there are two such places. The side panel sits next to the conversation, which stays visible, so the dashboard can remain open while the user continues to chat with Claude. Full screen fills the chat area. The side panel suits Priya's case, but it isn't available in every organization or conversation, so she should check whether her organization has it.